A clinical operations manager is about to draft a trial protocol with Claude and wants to know what the opening overview will contain and how long it will run. She is using the clinical-trial-protocol skill, a Claude Code skill in Anthropic's anthropics/healthcare GitHub repository. Its Step 2 subskill, "Clinical Protocol Foundation", produces the title page and Sections 1-6. For Section 1, PROTOCOL SUMMARY, it sets a target of 150 lines across three components. Section 1.1, the Synopsis, gets 50 lines. Section 1.2, the Schema, is a text-based flow diagram of 30 lines. Section 1.3, the Schedule of Activities (SoA), is a table of 50 lines. The skill describes its output as a preliminary protocol that does not constitute official FDA or IRB determination or approval.